**Recovering an action after missing a timed prompt**

If you return to Claude Code and find that Claude has moved on while a prompted action was blocked, the action can still be retried. Open `/permissions`, select **Recently blocked**, and approve it there. Should the same run of blocks produce another prompt, that one stays open until you respond, unless the session is in Code Mode. This is the outcome when nobody answers within the two-minute countdown that auto mode can display after three consecutive classifier blocks, marked by `Claude Code will automatically block this request`.